Once you are certain that client writes made between a backup and its restore are unneeded, you can delete the leftover database in self-hosted Claude Managed Agents. There is no undo. Docker Compose operators change to the old release's Compose directory and enter:

```bash
docker compose exec -T postgres sh -c 'psql -U "$POSTGRES_USER" -d postgres -c "DROP DATABASE ${POSTGRES_DB}_upgraded"'
```

Kubernetes operators log in to the `postgres` database with a database administrator account and execute:

```sql
DROP DATABASE <database>_upgraded;
```

Both forms target the database whose name ends in `_upgraded`.